**Questions to ask before adding Reply.io MCP for Claude**

Reply.io MCP for Claude, or Reply MCP, is a plugin that connects a Reply.io outreach account to Claude. These questions help in deciding whether it fits a given way of working.

**What data does Claude work with?**
It works with the data that the signed-in person already has access to. The connection is made by signing in with a Reply account.

**Can it create new sequences, or only manage existing ones?**
It can build them from scratch. A user can create a sequence, give it email and LinkedIn steps, add A/B variants, set its schedule and choose its sending accounts, all through Claude.

**Is it useful to a team that works with Jason AI SDR?**
Jason AI SDR is covered directly. Its drafts can be approved, rejected or regenerated from Claude, and the plugin also lets users manage playbooks, offers and knowledge bases.

**Will Claude make large changes without asking?**
The plugin's listing in the Claude marketplace states that Claude checks with the user ahead of high-impact actions. Archiving a sequence is one example that it offers, and changing who owns a sequence is the other.

**How is it added?**
The marketplace listing has an "Add to Claude" link, which opens in a new tab.